OneLogin can act as the identity provider for single sign-on (SSO) to Claude. The integration covers Claude Team plans, Claude Enterprise plans, and Console organizations, and a Console organization needs a parent organization to qualify. SCIM provisioning, through which OneLogin creates, updates and deletes users in Claude, has narrower availability than SSO. It is offered only on Enterprise plans and eligible Console organizations, so a Team plan gets OneLogin SSO without SCIM.